# Briefing for IT administrators: wider mobile restrictions in Claude Team and Enterprise

**What was announced.** A Claude changelog entry dated Dec 9, 2026, titled "Mobile restrictions cover browsers, notifications, and calls," reported a change to the mobile access setting on Claude Team and Enterprise plans. This is the setting that controls access to an organization from the Claude mobile apps.

**What the setting now reaches.** In addition to the Claude mobile apps themselves, the setting covers three more things:

- claude.ai when it is opened in a browser on a phone or tablet
- push notifications sent to the mobile apps
- Claude Duet voice calls

**What administrators have to do.** No action is needed. The change came without a new setting, and it works through the control that organizations already had. A person whom the organization had already blocked from the Claude mobile apps is now covered for mobile browsers, push notifications and Claude Duet voice calls as well.

**Where the control is.** Its location did not move. Administrators still find it under Organization settings > Capabilities > Claude mobile apps. The label names the apps, although the setting's scope now includes the three additions listed above.

**Where the limits are documented.** The changelog entry points to the Help Center, which lists the current limitations.